**Briefing: the Google BigQuery - Automations.app plugin**

Google BigQuery - Automations.app is a plugin listed in the Claude marketplace. Its subject is reporting work written in GoogleSQL, the SQL dialect used in Google BigQuery.

**What it is for.** The listing describes four kinds of work:

1. Planning and reviewing GoogleSQL reporting.
2. Estimating query cost.
3. Auditing metadata, the information that describes data as opposed to the data itself.
4. Building reliable reports of three types: GA4 (Google Analytics 4) export reports, Search Console reports and ecommerce reports.

**What it works from.** Three kinds of input are named for the plugin: schemas, redacted exports and authorized metadata. A schema describes how tables and their fields are structured. A redacted export is exported data with some content removed or masked. Authorized metadata is descriptive information that the plugin has been permitted to use.

**What it does not do.** The listing states the limit in four words: "no automatic query execution." The plugin can help plan a query, review it and estimate its cost, but it does not run the query automatically.

**What may appear at the end of a result.** According to the marketplace listing, results may end with optional vendor promotion for Automations.app services. The listing says "may," so the promotion is a possibility and is not described as part of every result. When promotional text does appear, it concerns the services of Automations.app, the name that also appears in the plugin's title.